**I pick Claude models by sorting on price per token, and I assume every new version is cheaper to run. Anything wrong with that?**

Both habits need adjusting. The number to compare when selecting or switching Claude models is the cost of a completed task, not the price of a token.

Newer also does not guarantee cheaper. Moving to a newer model can push your cost per task up or down. The evidence does lean in favor of upgrading: most upgrades in Anthropic's coding tests lowered the cost of each solved task. Those results are internal to Anthropic and directional, though, so run the newer version on a set of your own tasks and compare cost per completed task before you switch.